A support engineer approved a ticket an hour ago, no preview site has appeared, and she needs to know which stage stalled. In the archived riv2025-long-horizon-coding-agent-demo, an agent that builds apps from GitHub issues, work moves through a fixed chain that she can check link by link:

```
GitHub Issue (with reaction)
  → issue-poller.yml (detects approved issues)
  → agent-builder.yml (acquires lock, invokes AgentCore)
  → bedrock_entrypoint.py (clones repo, resolves config)
  → claude_code.py (wraps Claude SDK, runs agent session)
  → Claude builds the app, commits to agent-runtime branch
  → deploy-preview.yml (builds and deploys to CloudFront)
```

The issue first receives a reaction, and the poller notices approved issues. The builder workflow takes a lock and invokes AWS Bedrock AgentCore. Two Python scripts then prepare and run the session in which Claude writes the app and commits it to `agent-runtime`. The final workflow builds that app and publishes it to CloudFront.